**Q: I've worked with plenty of APIs, but I'm new to Managed Agents. Is there a type that represents the tool defaults once they've been worked out, as opposed to the optional settings?**

There is: `BetaManagedAgentsAgentToolsetDefaultConfig`. Anthropic's beta Managed Agents API defines it as the resolved default configuration for agent tools. It contains two fields, an `enabled` boolean and a `permission_policy`, which is the permission policy for tool execution. That policy is a `BetaManagedAgentsAlwaysAllowPolicy`, a `BetaManagedAgentsAlwaysAskPolicy` or a `BetaManagedAgentsAutoPolicy`.

Its counterpart, `BetaManagedAgentsAgentToolsetDefaultConfigParams`, has fields with the same two names, but there each one is optional and nullable. In the resolved type, neither `enabled` nor `permission_policy` is marked optional or nullable.